**Giving Claude domain-specific knowledge with RAG**

Summary indexing and re-ranking can significantly raise precision, recall, and overall accuracy in question answering, the Capabilities README of the Claude Cookbooks says. It names them as examples of what one guide teaches. That guide supplies Claude with domain-specific knowledge by way of retrieval-augmented generation (RAG): it starts a RAG system from nothing, tunes its performance, and adds an evaluation suite. In the anthropics/claude-cookbooks repository it is called "Retrieval Augmented Generation with Claude".